Marta maintains an in-house agent framework, and a colleague suggests a compromise for their tool servers: keep the hidden per-connection memory, but let each server opt out of it. She wants to know whether that would end their lost-state and caching trouble.

The Model Context Protocol (MCP) proposal SEP-2567, "Sessionless MCP via Explicit State Handles" (Standards Track, created 2026-03-11, status Final), says it would not. It argues that the problems of session scoping, such as undefined session lifetime and list endpoints that cannot be cached across sessions, apply whether sessions are mandatory, as in the spec when it was written, or made optional. The proposal therefore removes sessions and the `Mcp-Session-Id` header, and servers carry state through explicit IDs such as a `basket_id`. SEP-2567 is a historical record, so Marta should confirm requirements in the current MCP specification.